The fallback credit token, found in `stop_details.fallback_credit_token` under the Claude Messages API beta `fallback-credit-2026-07-01`, is not present on every refusal. The token normally lowers the cost of retrying a refused request on another model. When a refusal arrives without it and the application retries anyway, server tools can run a second time and be billed a second time.